An architecture practice opens a claude.ai project for each new client, and an assistant adds the billing codes at the end of the month. The developer who maintains the invoicing export notices that most of the spend shows no code.

The order of steps causes this. A project tag is a label on a claude.ai project, with a key such as `cost_code` and a value such as `CC-4410`. In Usage and Cost Analytics API reports by project tag, usage is credited to whatever value the project held at the moment the usage occurred. Adding the tag afterward leaves earlier usage where it was, and so does changing or removing it.

The fix is to tag each project before anyone begins working in it, either in claude.ai or through the Admin API. Reports by project tag are in beta and open only to Claude Enterprise organizations with access to project tags.